# Design note: what Full access changes for guest channels in Claude Tag

Claude Tag's setting **How should Claude work in channels with guests** has three values, and they govern Slack channels that include guest accounts. **Restrict** refuses to reply. **Channel only** brings replies back with channel-only access. **Full access** brings them back with the full access of the scope, meaning the channel, workspace, or **Slack** page where the value is set.

**Who can select it.** **Full access** is reserved for an organization Owner.

**What it doesn't restore.** Workspace search stays unavailable from any channel that includes guests, **Full access** included. Search returns when the guests are removed.

**What it turns off.** Under **Full access**, Claude skips the guest check in every channel that the scope covers. This side effect matters for a channel that keeps receiving "Couldn't check this channel just now. Please try again in a moment." When the message recurs in one channel, the membership check may be failing on an unusually large channel, and setting **Full access** on that channel's page usually stops it. The message ends because the check no longer runs, so what **Full access** exposes should be weighed before the change.

**Why it isn't a general remedy.** Claude tests a channel for guests and also for sharing across workspaces before replying. The resulting messages read much alike, yet their causes and fixes are separate, and one of them is merely a notice on a reply that Claude still delivers. Identifying the exact text comes first, and only then does it make sense to decide whether the guest setting is involved.